A dry run, in the context of the Message Batches API, is one test call to the Messages API using the same request shape that the batch will repeat. Doing this before submission helps avoid validation errors in the batch. For very large datasets, a second practice helps with manageability: consider dividing the work among multiple batches instead of sending it all as one.